Claude Design, according to Anthropic product designer Nate Parrott's July 24, 2026 article, works inside any conversation with Claude, including Claude Code and the Artifacts tab. It is available in beta on paid plans: Claude Pro, Max, Ultra, Team, and Enterprise. Parrott states that nothing changes for people who already work at claude.ai/design. He credits the product's current shape to people at Anthropic finding uses he hadn't planned for.